**Decision guide: how should a Messages API agent get a new capability?**

A developer who wants Claude to do something new inside an agent can define and run a tool of their own, but other routes exist. These questions help choose among them.

**Does the agent need to run code or search the web?**
Add code execution or web search. Anthropic provides both tools for the Messages API, and both run on Anthropic's side.

**Does the agent need outside services or data, and would you prefer not to build every tool?**
Consider the Model Context Protocol (MCP). It connects Claude to outside services and data without requiring you to define and run every tool yourself. For hands-on practice, Claude Academy offers the course Introduction to Model Context Protocol, in which you build MCP servers and MCP clients using the Python SDK.

**Does the agent need to work with software that offers no other way in?**
That case calls for computer use, another tool that Anthropic provides. Keep it for such software. If some other way into the software exists, take that way.

| Need | Route |
|---|---|
| Executing code | Code execution, which runs on Anthropic's side |
| Looking things up on the web | Web search, which runs on Anthropic's side |
| Reaching outside services and data without defining and running every tool | MCP |
| Working with software that has no other way in | Computer use |